A single view of which AI agents had been built, what they cost and whether they ran last night was something ABC Legal CTO Brandon Fuller lacked while the legal document delivery company's early agents ran as scheduled tasks on employees' own desktops. He also wanted them to run unattended. His answer, described in Anthropic's August 17, 2026 customer story, was to deploy Claude Managed Agents, which put always-on agents in the cloud under a common deployment structure, with shared workspaces and one surface for audit and billing.